One HTTP client class in a sports-recap generator has to talk to two clouds: match summaries run on Claude Platform on AWS, and player profiles run on Claude Models on Google Cloud (Anthropic managed). The developer wrote a single `set_project()` helper and assumed that it could point requests at the right workspace the same way on both.

The two platforms read the workspace from different parts of the request:

- **Claude Platform on AWS:** the request names its workspace in the `anthropic-workspace-id` header.
- **Claude Models on Google Cloud (Anthropic managed):** the request names its workspace in the base URL.

A workspace is the unit that separates projects inside an organization, with an ID that starts with `wrkspc_`. The helper therefore needs two branches. Switching workspace on AWS means changing a header value, and switching on Google Cloud means sending the request to a base URL that names the other workspace.